Faced with a `ValueError` about a missing region after an upgrade to the `anthropic` Python SDK 1.x, a developer may be tempted to type in whatever region seems likely. That guess should be avoided. When it is unclear how the deployment gets its region, flag the `AnthropicBedrock` call as requiring `AWS_REGION` or `aws_region=` and ask the people who run it. Confirmation that it was really running on the 0.x fallback is what justifies writing `aws_region="us-east-1"`.